Shaping the framework and flow of presentation decks for live bootcamp lectures is one internal task that an AI upskilling company gives to Claude, through its education team. Collecting feedback on new initiatives and strategic plans is another, handled by the leadership team. Both uses are listed in Anthropic's customer case study of Section, whose bootcamp programs host the lectures.